Checking two hundred customers for zero data retention (ZDR) eligibility on Claude Platform calls for a single download of the current file, because the rule is once per version and not once per customer. Where the company's traffic runs doesn't change where the download comes from: even on a cloud platform, the requests go out from its Claude API organization, since only the Claude API supports them. A company unable to use the API asks its Anthropic account team for the file together with the version ID. The file in every case is Anthropic's ZDR eligibility list.